**Announcement to agent owners: dynamic workflows will be switched off**

To everyone who owns an agent, a scheduled deployment or a client on our self-hosted Claude Managed Agents server:

We plan to disable dynamic workflows, the beta feature that lets an agent write a script to start many other agents. The script executes in the server's own process, which is true of no other agent-written code. An interpreter denies it files, the network, other programs, environment variables, credentials and other sessions, but nothing sandboxes the interpreter. The feature should stay on only where that is accepted, and we have chosen to turn it off.

**Why you need to act first.** Once the feature is off, a session can't be started with an agent that still has workflows.

**Agent owners.** We will list the agents whose multiagent type is `multiagent_20261001`. If yours is among them, turn workflows off in the agent's workflow settings.

**Creators of scheduled deployments and clients.** If you use an earlier version of one of those agents, switch to the new version.

**Our part, which comes last.** We will add the following to the settings file (it does not go in `.env`) and apply the change:

```yaml
workflows:
  enabled: false
```

We will then try to create an agent with this multiagent configuration:

```json
{ "type": "multiagent_20261001", "workflows": { "type": "enabled" } }
```

A `400` error that includes `this server runs no workflows` confirms the switch.

**Open runs.** The setting does not cancel them. Each one continues until it finishes or we end it.